An endpoint URL ending in `/cma-webhook` belongs to the old claude-cookbooks setup of the Linear bridge and has to be changed by anyone switching to the new code. The place to edit it is Claude Console → Manage → Webhooks. Now that the Linear × Claude Managed Agents example lives in the claude-quickstarts repository, its route for the Anthropic webhook is the following:

```
/managed-agents/webhook
```